Pushwoosh ManyMoney is a Claude marketplace plugin for running a Pushwoosh project from an AI client, and its tool list includes a group of cloning tools. They are `clone_email_template`, `clone_filter`, `clone_journeys`, `clone_line_preset`, `clone_push_preset` and `clone_rich_media`. Each name starts with the `clone_` prefix and ends with the kind of object involved.